**Getting a change to an @claude plugin submitted**

To propose a change, a contributor works in a fork, on a branch created from `main`, and follows the project's guidelines while editing. The pull request also targets `main`, and its description should say clearly what changed and why. Someone contributing for the first time will be prompted by a bot to sign the CLA, Anthropic's Contributor License Agreement. CONTRIBUTING.md sets out this sequence as the pull request process for anthropics/claude-tag-plugins.